The AWS account that holds an Enterprise Frontier Safeguards (EFS) S3 bucket is itself a route to the bucket's contents. Anyone in it who can create IAM roles, or who has wide S3 and KMS rights, is able to read transcripts, review files and file metadata, delete files, and cut off Anthropic's access. Weigh that before sharing the account. Turning on CloudTrail data events for the bucket records each delete made by a role, naming the role and its source identity, though lifecycle expiry does not appear in those events.